The Risk-Benefit Balance passage in protocol Section 2.3 is where Anthropic's clinical-trial-protocol skill, from the anthropics/healthcare repository, has Claude weigh the identified risks against the potential benefits. It also compares them with the risks of standard care or of no treatment. If the study's risks are higher, Claude justifies them by greater potential benefit or by the seriousness of the disease. An ethical justification statement is part of the passage.